A tester at a language-school scheduling company edits the `workspace_uuid` value in a stored copy of an Anthropic access event, reruns the integrity check, and sees it pass. She files a bug.

The check behaved correctly. Claude Platform's transparency log (beta, for eligible Access Transparency customers) commits each event as a leaf, a deterministic serialization of documented fields. A successful verification establishes that the leaf fields of the event she holds are, byte for byte, what Anthropic committed to the log.

Served fields that no leaf version includes fall outside the proof, and `workspace_uuid` is one of them. The same holds for a field that Anthropic adds to events later: it is covered only once a leaf version includes it. For a meaningful tamper test, she should alter a field that belongs to the leaf.